Where an electrocardiogram (EKG) gets read changes what a trial protocol must say about it. Central laboratory analysis calls for a summary of how data are collected, transmitted and archived, with more in the study's MOP, a separate document for procedural detail. Local reading calls for the handling, the format (for example digital or paper) and local review instructions. In either case the writer says whether the EKG serves screening only and gives collection and interpretation directions, like timing relative to dosing. This guidance is in Section 8.2 of the protocol template in Anthropic's anthropics/healthcare clinical-trial-protocol skill.